**Two things that won't fail a plugin eval build**

A Claude Code plugin might score below the no-plugin baseline, or its HTML report might fail to be written or published. Neither outcome affects the exit code of `claude plugin eval` (Claude Code v2.1.269 or later), so a CI gate built on that code doesn't react to them. The comparison with the baseline is still reported for you to read; it is the with-minus-without delta, shown as `Δ`.